**Q: Zoom classic OAuth scopes, Account category. What's in it?**

Three scopes. The classic OAuth scopes reference in the Zoom plugin for Claude (part of Anthropic's knowledge-work-plugins repository) lists them with these descriptions:

- `account:master`: "View and manage sub accounts"
- `account:read:admin`: "View account info"
- `account:write:admin`: "View and manage account info"

A scope here is a permission that a Zoom app requests through OAuth, and each one comes with a list of associated APIs. The descriptions split the category two ways: `account:master` is about sub accounts, while the two `:admin` scopes concern account info, one for viewing it and one for viewing and managing it.